An operations team runs a data migration agent on Managed Agents. Midway through a session, they learn that one table is being retired and want the agent to skip it from now on. The developer's first idea is to alter the `system` field the running agent works from.

That route is closed: in Managed Agents, the agent's own `system` field cannot change during a session. The way to add a system instruction partway through is to send a `system.message` event. The instruction takes effect on that turn and continues to apply to all later turns, so the team sends "skip the legacy orders table" once.

This event is the Managed Agents form of mid-conversation system messages and requires a supported model, such as Claude Opus 5.5 on the Claude API. The Messages API does the equivalent by appending a `role: "system"` message to `messages`.